Devon's feature drafts replies for a travel agency's inbox with one Messages API request on Claude Platform. He ran it on last month's real messages and graded each draft against his written description of a good reply. Most passed, but the ones about baggage missed. A teammate suggests rebuilding it as a workflow, meaning several requests in an order the code sets.

That move is premature. Where a single request misses, the first step is to improve the request itself: its instructions, the articles it carries, and its examples. Devon clarifies the instructions, has his code include the baggage help article, swaps in a better past reply as an example, and grades again.

If the drafts then match what he wrote down, he ships the single request and stops there. A workflow comes up only if it still falls short.